At a civil-engineering contractor, the month-end report splits Claude spending by construction site. The developer's script sums usage per project, and everything staff do in standalone chats lands in a growing row called "unassigned."

The Usage and Cost Analytics API addressed this gap on December 16, 2026. It gained a breakdown of usage and cost by tag, such as a cost code. The breakdown covered projects and also the chats and sessions outside them, so a site's code can gather both kinds of work in one line of the report.

Availability was limited: the breakdown was in beta and open to eligible Claude Enterprise organizations. The developer should first confirm that the contractor is eligible, then switch the report from project totals to the tag breakdown. Anthropic's guide "Include chat and session tags in a report" covers the request.